**PointOne's time-entry and timer tools for Claude**

PointOne, a timekeeping and billing-compliance platform for law firms, has a Claude connector with five tools for time entries and three for timers. The time-entry tools are `create_time_entries`, `list_time_entries`, `update_time_entry`, `delete_time_entry`, and `release_time_entries`. For timers, the connector supplies `start_timer`, `stop_timer`, and `get_active_timer`. Together these account for eight of the connector's 16 tools.